**A truncated turn with little visible output**

A developer sees a Claude Opus 5.6 coding agent stop partway through a long refactor, although the returned text looks far shorter than the configured limit. Unreturned thinking can explain the gap: it spends the same token budget as the visible output. The budget in question is `max_tokens` in the Claude API request. For agentic coding work, raising it to 128,000 and streaming the response is the recommended setup, since lower values risk ending long turns early.